**What 20-30 tickets do to a conversation history**

Picture a Claude agent working through 20-30 support tickets one after another. Each ticket needs classification, research, prioritization, routing and a drafted reply. The tool result of each classification, knowledge base search and draft is added to the conversation history, so the token count climbs with every ticket handled. The Claude Cookbook's November 24, 2025 recipe on context compaction in the Anthropic Python SDK uses this customer service scenario and describes the pattern as linear token growth.